**Q: What do I send to OpenShell to ask for a new network rule?**

Submit a proposal with `POST /v1/proposals` on NVIDIA OpenShell's sandbox-local policy API at `http://policy.local`. The body takes an `intent_summary` and one or more `addRule` operations, and each `addRule` carries a complete narrow `NetworkPolicyRule`. The OpenShell Policy Advisor guide from v0.1.2 gives this example:

```json
{
  "intent_summary": "Allow gh to update repository contents in NVIDIA/OpenShell only.",
  "operations": [
    {
      "addRule": {
        "ruleName": "github_api_repo_contents_write",
        "rule": {
          "name": "github_api_repo_contents_write",
          "endpoints": [
            {
              "host": "api.github.com",
              "port": 443,
              "protocol": "rest",
              "enforcement": "enforce",
              "rules": [
                {
                  "allow": {
                    "method": "PUT",
                    "path": "/repos/NVIDIA/OpenShell/contents/**"
                  }
                }
              ]
            }
          ],
          "binaries": [
            {
              "path": "/usr/bin/gh"
            }
          ]
        }
      }
    }
  ]
}
```

This proposal holds a single operation, limited to one host, port, method, path pattern and binary.